**Microsoft Ads Optimizer: an overview of the plugin**

Microsoft Ads Optimizer is a plugin in the Claude marketplace for advertisers who use Microsoft Advertising, the platform also known as Bing Ads. Automations.app made it. The plugin is filed under two categories, Marketing and APIs, and carries the Verified developer tier. That tier concerns the developer: Verified plugins come from developers whose identity Anthropic has verified, which here means Automations.app.

The marketplace listing describes four jobs. The plugin audits Microsoft Advertising campaigns, finds search-term waste, validates UET (Universal Event Tracking) and conversion tracking, and drafts PPC (pay-per-click) improvements for Search, Shopping and Performance Max.

This work is divided among 11 agent skills, and every one of them is read-only. Each skill has its own identifier and its own task. The skill `microsoft-ads-account-audit`, for instance, audits Microsoft Advertising accounts and diagnoses material changes in PPC performance. Its coverage extends to four campaign types: Search, Shopping, Performance Max and Audience.

The two lists of campaign types differ by one entry. The plugin's general description names Search, Shopping and Performance Max as the targets of its drafted PPC improvements. The description of `microsoft-ads-account-audit` names those three and adds Audience campaigns to the scope of its diagnosis.